# `stream: true` in a Message Batch

`stream: true` is the Messages API setting that asks Claude for a streamed response, and the Message Batches API does not support it. Including it in a batched request returns a validation error. The cause is the way batch output is delivered: results come back as a single file, not as a stream. A request reused from streaming code needs this setting taken out before it joins a batch.